**How do I prove Claude Code's Bash sandbox is actually blocking anything? I assume any permission mode is fine for a test.**

It isn't: use the Manual permission mode. Other permission modes can approve Claude's request to rerun a blocked command outside the sandbox, and that rerun can then succeed.

Start Claude Code in a project where sandboxing is on, picking a folder other than your home folder, since the first test writes there. Switch to Manual, then ask Claude to run these two commands, approving each if asked:

```bash
touch ~/sandbox-probe
curl --noproxy '*' https://example.com
```

Should Claude ask to rerun either one unsandboxed, choose **No**. A working sandbox blocks both commands, so ask Claude what each error says.